Dana maintains an Android app for a book club network. Its older code joined Zoom meetings with a number and a password, and she is now rebuilding the call screen as a fully custom interface on Zoom's Video SDK. She wonders whether she can carry those two values over into the new join code.

She should leave them behind. The Android Video SDK skill in the Zoom plugin, a partner-built Claude plugin in Anthropic's knowledge-work-plugins repository, warns against using Meeting SDK payload fields, namely `meetingNumber` and `passWord`, in Video SDK flows. Those fields belong to the Meeting SDK, while a Video SDK session is joined by `sessionName` and token. For the rebuild, Dana drops `meetingNumber` and `passWord` from the join flow, has her backend generate a short-lived token with the Video SDK Key/Secret, and joins using that token together with a `sessionName`.